Engineers at a robotics lab start short-lived Slack channels from their public #firmware channel. A developer was about to write a job that copies the firmware team's standing guidance, execution environment and model into each one.

Part of that job is unnecessary. In the Claude Tag API (beta, for Claude Enterprise organizations only), a channel started from another channel is a code channel, and the original is its parent. Settings normally pass from the organization's Slack defaults to the workspace to the channel. The parent adds a level between the code channel and the workspace, as long as it is a public channel in the same workspace.

That level supplies two settings only: `instructions` and `environment_id`. The parent's `model` doesn't pass down, so the job still has to store it on each code channel or on the workspace. Once the parent is no longer public, it stops counting as a level.